**Troubleshooting: duplicate, empty and missing rows in a Claude Managed Agents chat transcript**

These problems appear when a chat interface draws its transcript from the session event stream, `GET /v1/sessions/{id}/events/stream`.

*The user's message shows twice.* The interface added it on send and again on receipt. The stream returns the client's own events: `user.message`, `user.interrupt`, `user.tool_confirmation`, `user.tool_result`, `user.custom_tool_result` and `user.define_outcome`. Draw each one once.

*A "Reasoning" bubble is always blank.* It is bound to `agent.thinking`, which is a progress signal with no thinking content in it. Replace the bubble with an activity indicator and take the agent's text from `agent.message`.

*An unexplained row reads `agent.thread_context_compacted`.* It reports that the conversation context was compacted. Show it as a notice or hide it.

*An approval stays marked "sending".* The tool call may have closed before the `user.tool_confirmation` reached it. A confirmation of that kind is not echoed, so the row needs some other way to clear.

*Stop was pressed, the request was accepted, and nothing was logged.* Check whether the session had reached its budget cap. In that pause a `user.interrupt` is accepted, ignored and left out of the events entirely. Look earlier in the stream for `session.status_idle` and read its `stop_reason`.

*A thread event appeared in a session with one agent.* A budget pause explains this too. The primary thread emits `session.thread_status_idle` when it pauses at the cap, including in a single-agent session, so the renderer must tolerate that type.